UST, a global digital transformation company, was training 20,000 of its associates on Claude worldwide, the UST case study on claude.com reported. The people being trained were engineers, architects, consultants, and industry specialists. Alongside the training, the case study said that UST was building specialized teams whose purpose is to deploy Claude for the company's clients.